Nearly half of respondents, 46%, named integration with existing systems as a challenge in deploying AI agents, making it the most cited barrier overall. Cost of implementation followed at 43%, and data access or data quality at 42%. The question covered both problems organizations had already met and those they anticipated meeting. These top three barriers were reported in the 2026 State of AI Agents Report, published as a guide on claude.com.